A chess-coaching app sends each student's whole game discussion back to Claude Fable 5.2 on every move, earlier `thinking` blocks included. Its developer has been rereading transcripts to guess whether that reasoning still counts.

Claude Fable 5.2 has preserved thinking: each block's `signature` records the system prompt, tools and messages that preceded it, and the Messages API checks for a match on replay. The outcome is reported in `input_transformations`, a top-level array next to `usage` in the response body. It is the contract for dropped or failed blocks. Send the beta header and every response from a thinking-capable model includes it:

```http
POST /v1/messages
anthropic-beta: thinking-binding-controls-2026-08-01
```

```python
body = response_json  # parsed response body
print(body["usage"], body["input_transformations"])
```

An empty array means nothing was dropped and nothing failed. Otherwise each affected block has one entry.